**Homepage is `app.example.com`, OAuth redirect is on `auth.example.com`. Same parent, so my Linked billing app should pass the domain rule, yes?**

No, a shared parent isn't enough. For a Linked billing app (Claude Platform OAuth, beta), the app's domain comes from its homepage, which here makes it `app.example.com`. A domain covers itself and the subdomains beneath it. `auth.example.com` is a sibling of `app.example.com`, so the homepage doesn't cover that redirect URI.

The fix is to set the homepage on `example.com` in the Claude Console. Both `app.example.com` and `auth.example.com` are subdomains of `example.com`, so that homepage covers the two of them.